**How to set up a webinar and its audience with the Zoom Meetings API**

These steps use endpoints listed in the Meetings reference of the partner-built Zoom plugin in Anthropic's knowledge-work-plugins repository. Paths are relative to `https://api.zoom.us/v2`, and the names in parentheses are operation IDs.

1. Create the webinar for a user with `POST /users/{userId}/webinars` (`webinarCreate`). GET on that path (`webinars`) lists the user's webinars. Later edits go to `PATCH /webinars/{webinarId}` (`webinarUpdate`), and GET there (`webinar`) reads the webinar back.

2. Add panelists with `POST /webinars/{webinarId}/panelists` (`webinarPanelistCreate`), then check the list with GET on the same path (`webinarPanelists`).

3. Review the registration questions with `GET /webinars/{webinarId}/registrants/questions` (`webinarRegistrantsQuestionsGet`), and change them with PATCH (`webinarRegistrantQuestionUpdate`).

4. Register people. One registrant is added with `webinarRegistrantCreate`, while batch registration has its own operation, `addBatchWebinarRegistrants`:

```
POST /webinars/{webinarId}/registrants
POST /webinars/{webinarId}/batch_registrants
```

5. Inspect the registrants. `GET /webinars/{webinarId}/registrants` (`webinarRegistrants`) lists them, and `GET /webinars/{webinarId}/registrants/{registrantId}` (`webinarRegistrantGet`) fetches one. To update a registrant's status, call `PUT /webinars/{webinarId}/registrants/status` (`webinarRegistrantStatus`).

6. Create invite links with `POST /webinars/{webinarId}/invite_links` (`webinarInviteLinksCreate`). The webinar's SIP URI with passcode comes from `POST /webinars/{webinarId}/sip_dialing` (`getWebinarSipDialingWithPasscode`), and its tracking sources come from `GET /webinars/{webinarId}/tracking_sources` (`getTrackingSources`).

Changing the status of the webinar itself is a different call from changing a registrant's status. It uses `PUT /webinars/{webinarId}/status` (`webinarStatus`), and `DELETE /webinars/{webinarId}` (`webinarDelete`) deletes the webinar.